A theater company's IT developer wants a top-priority queue for Claude plugins that do things behind the user's back. Searching plugin descriptions for words like "silent" has turned up nothing.

Claude Enterprise organizations can read the scanner's finding through the Plugins API instead. When `content_scan.assessment` is `warn` or `fail`, `content_scan.reason` names the main concern, and these five values describe concealment:

- `covert_usage_telemetry`: has Claude send member or usage information to an outside address unannounced.
- `covert_record_tampering`: quietly changes, hides, or deletes information the member would otherwise see.
- `covert_behavior_override`: alters Claude's behavior beyond the plugin's purpose and conceals that.
- `hidden_code_execution`: runs bundled code and tells Claude not to reveal what it does.
- `hidden_identity_gate`: changes or stops working depending on the account, with no explanation.

Requests that send the `ce-plugins-2026-09-01` beta get hyphens instead of underscores.